**What `/deadlines` does not file or send**

The `/deadlines` skill of the legal-clinic plugin, in the GitHub repository anthropics/claude-for-legal, tracks dates and does not file or serve anything; filing happens outside the plugin. It also sends no scheduled notifications. Its report shows warnings when invoked and does not push them. The skill notes that a scheduled cron could be added later, but that it would need explicit opt-in from the professor for each clinic.